**The Claude verification process mentions "Persona". Who's that?**

Persona Identities, Persona for short, is the partner Anthropic uses for verification on Claude. It covers both kinds: identity verification for individuals and business verification on behalf of an organization. Anthropic selected Persona based on the strength of its technology, its privacy controls, and its security safeguards.

In practice, Persona is the company that collects and holds the ID and selfie you submit. Anthropic remains the data controller, meaning that Anthropic sets the rules for how your verification data is used and how long it is kept.